**Which clock applies? Dates that govern Claude plan API credits**

Claude Max, Ultra, and Team plans deposit monthly Claude API credits into one linked Claude Console organization. Several events affect that organization's budget, and each one follows its own clock.

*The calendar month.* A Console organization has a monthly spend cap, and that cap starts over on the first day of every calendar month. Paying with plan credits earns no exemption. A request funded by included credits adds to the month's total against the cap, and rate limits and spend limits operate as they do for any organization.

*The billing cycle.* The credits themselves refresh when the Claude plan's billing cycle turns over, or monthly on an annual plan. A subscriber billed on the 22nd therefore has two dates to track: the cap resets on the 1st, and new credits follow the payment on the 22nd.

*The moment of a Max-to-Ultra upgrade.* Prorated API credits arrive right away, and every billing cycle after that brings $200 USD. Subscriptions through Google Play follow a slower clock: the $200 USD credit comes later, by the next renewal at the latest.

*The seven-day wait for Team.* Moving from Max or Ultra to Team ends the link between the Console organization and the old plan. A Team owner can claim the team's credits once the Team plan has been active for 7 days.

| Event | Timing |
| --- | --- |
| Spend cap reset | First of the calendar month |
| Credit refresh | Billing cycle (monthly on annual plans) |
| Prorated credits after Max to Ultra | Immediately |
| First Team claim after upgrading | After 7 active days |